A pull request for a darts league scoring app queries the accounts table as soon as the browser returns from Claude's approval page, the page where a person approves signing in with Claude while adding the app's connector. The reviewer asks for the lookup to move further down.

In this beta flow, where endpoints and behavior can change, the authorization server establishes who the person is before it searches for an account. First it finds Claude's saved request, the authorization request that started the connection, using the `state` that the server itself sent in its sign-in request. It checks the callback's `iss`. Next it exchanges the code and validates the ID token. Only after those steps does it look for the player's account, by `sub` and then by email address.